Railway supports linked billing, a feature that is in beta. It comes with a condition: Anthropic must bill the customer's Claude Platform organization directly. A customer who meets that condition can link the organization in Railway. Once the link is made, Anthropic is the party that bills the customer for the Claude usage that takes place in Railway.